**Q: Is competitive intensity treated as a company-specific risk in Anthropic's initiating-coverage skill?**

No, it falls under industry/market risks. In Task 1 (Company Research) of the initiating-coverage skill in Anthropic's financial-services repository, the industry/market list has four entries: competitive intensity, regulatory changes, technology disruption, and market saturation.

The company-specific list is separate and has six entries. They are execution risk (can management deliver?), customer concentration among top customers, key person dependency, product or technology obsolescence, geographic concentration, and integration risk, which applies if there has been recent M&A. Technology shows up in both lists, as obsolescence for the company and as disruption for the industry.